Concurrent tool execution, early starts, caching of repeats and timeouts are the levers for slow tools between Claude API calls. Independent read-only tool calls run at the same time, each one starts as it finishes streaming, repeated calls are served from a cache, and timeouts are added. Tools that have side effects or must run in a set order call for caution or for skipping these levers, and so do tools that are already near-instant.